A language-tutoring app charges each partner school for the Claude lessons its students take, but the founder wants to give every new school its first trial lessons for free while still seeing how much that school uses.

Linked billing, part of the Claude Platform OAuth beta, lets the app (the operator) choose the payer request by request. The school has a user profile, the record that the operator names on its requests. For a free lesson, the back end still puts that profile's ID in the `anthropic-user-profile-id` header, which makes the request count in the school's usage whoever pays. It then has two ways to take the cost itself: omit `billing_policy` from the request body, or include it with `bill_to` set to `"self"`:

```json
{"type": "billing_policy", "bill_to": "self"}
```

Both choices put the trial lesson on the operator's own bill.